**Q: I'm new to the browser tools in the Claude Messages API. When a scroll call has an amount on it, what unit is that? Pixels? And what happens if it's missing?**

The unit is scroll-wheel notches, not pixels. In the browser toolset's `scroll` action, `scroll_amount` is an optional number that can range from a minimum of 1 to a maximum of 10. When it is left out, the default is 3 notches. This input scrolls up by five notches at a point in the viewport:

```json
{
  "scroll_direction": "up",
  "target": {"type": "coordinate", "x": 200, "y": 500},
  "scroll_amount": 5
}
```

A value such as 0 or 11 falls outside the permitted range. Pixels do appear in the same input, but only in the `x` and `y` of `target`.